A tripwire test, as the anthropic-sdk-typescript `CLAUDE.md` defines it, asserts no behavior. It compares a hand-written list with the generated type the list was derived from, and it fails when the spec changes one without the other. Its failure message or comment names the hand-written code to update. The compiler or type checker can be the tripwire, so a list it already checks needs no test. Tripwires are a stopgap: each one goes away once the generator emits whatever depends on generated output.